A QA tester named Emeka is building a mock server so the team can test a role-details screen offline. He needs realistic sample text for a role's label and its summary line, and placeholder gibberish would hide layout problems.

The screen is fed by the Get Compliance Role endpoint of the Claude API, `GET /v1/compliance/organizations/{org_uuid}/roles/{role_id}`, and Anthropic's example 200 response gives him usable values. In it, `name` is "Organization Admin" and `description` is "Full administrative access to organization settings and members":

```json
{
  "id": "rbac_role_01SGBg3kEnZrdsVR2QmyJbvD",
  "created_at": "2025-03-12T18:22:41.123456Z",
  "description": "Full administrative access to organization settings and members",
  "name": "Organization Admin",
  "updated_at": "2025-03-14T09:05:17.456789Z"
}
```

Emeka returns this object from the mock with status 200. The short name fits a heading, and the longer description tests how the summary line wraps.